Counting links seemed like a sensible way to track spending in a birdwatching app that looks up recent sightings. The developer's script adds one unit for every result shown and one for every failed attempt, and its totals run well above the bill.

Claude's web search tool is metered by the search. One search is one use whether it returns two results or many, and a search that fails with an error is not billed. The script can drop its link counting and read the number of searches from each response:

```json
{
  "usage": {
    "input_tokens": 105,
    "output_tokens": 6039,
    "server_tool_use": {
      "web_search_requests": 1
    }
  }
}
```

The field is `usage.server_tool_use.web_search_requests`. On the Claude API, searches cost $10 USD per 1,000, plus standard token costs for search-generated content.